To keep sandboxes from regaining network access that they had before an upgrade, a self-hosted Claude Managed Agents rollback has to carry one post-upgrade change into the old configuration files. A related change has a deadline: TLS that you added after upgrading must be reversed before the new release stops running. Both concern the egress gateway. Enable it in the old files if you enabled it after the upgrade, and remove its newly added TLS early.